Dmitri administers laptops at a shipping company whose Claude Desktop setup was recently replaced with a new third-party configuration. He has left the import wizard off, and he wonders whether doing so also stops employees' sessions from the previous setup from carrying over.

It does not. Claude Desktop on third-party (3P), the mode that uses an organization's own inference provider, can automatically import sessions from an earlier third-party configuration on the same computer. That automatic import is unaffected by two settings under `claudeAiImport` in the managed configuration: `enabled`, which turns the import wizard on when set to `true`, and `allowedOrganizationUuids`, which lists the claude.ai organizations that users may import from. Dmitri should treat those two settings as controls on the wizard only. Leaving the wizard off, or restricting it to listed organizations, changes nothing about the automatic import of earlier third-party sessions.